**EFS go-live timer: what event starts it, and how long does it run?**

The clock starts when the first new object arrives under `safeguards-data/slab/` in your organization's folder of the bucket, and it runs for 10 minutes. That's the rule for a new Enterprise Frontier Safeguards (EFS) workspace on Claude Models on Google Cloud (Anthropic managed), where EFS is in beta. Before and during those 10 minutes, the workspace should get test requests and nothing else.

One case breaks the timer. If a different workspace already sends data to the same bucket, a new object doesn't show that this workspace's change took effect, so you have no valid starting event. Ask your Anthropic account team before you send real traffic.